Writing a setup guide for his team, Rashid assumed that any Opus is stronger than any Sonnet, and he wrote down which model should review which on that basis. Some of his combinations never triggered a review.

Claude Code's advisor tool, which lets the main model consult a second model at key moments, has its own capability ranking for that role. An advisor must rank at or above the session's main model. From lowest to highest, the main models run:

1. Haiku 4.5
2. Sonnet 4.6
3. Opus 4.6
4. Sonnet 5 or Haiku 5.5
5. Opus 4.7 or Opus 4.8
6. Sonnet 5.5
7. Sonnet 5.6
8. Opus 5 or later
9. Fable 5
10. Fable 5.1
11. Fable 5.2

So Opus 4.8 can't advise Sonnet 5.5. His guide should also note that the advisor is deprecated and turns off in January 2027.